**When a Claude Tag command doesn't work in a shared channel**

If `@Claude !status` or `@Claude !configure` doesn't work in a channel that includes people from another company, the channel type explains it. In such a channel, Claude Tag supports just `!help`, `!mute`, `!unmute`, `!restart`, and `!fast`. Someone from the other company can't mute, unmute, restart, or change fast mode, because `!help` is the single command open to them. These restrictions apply to Slack Connect channels, the name for channels shared with another company.